Acronyms keep tripping up a code-review bot. Its developer wrote a helper that guesses what Claude will call each Java class by putting an underscore before every capital, which yields `my_j_s_o_n_parser` and never matches.

The Anthropic Java SDK builds the name of a tool (a class passed to `addTool()` on the beta `MessageCreateParams` builder for Claude to call) with a narrower rule. All letters become lowercase, and the neighbors of each uppercase letter decide whether an underscore precedes it:

- It gets one when it follows a lowercase letter, so `ParseJSON` is named `parse_json`.
- It gets one when an uppercase letter comes before it and a lowercase letter comes after, so `MyJSONParser` is named `my_json_parser`.
- It gets none in every other position, including after a digit, so `S3Upload` is named `s3upload`.

These are the strings that `toolUseBlock.name()` returns. Annotating a class with `@JsonTypeName` sets a different name.